`findFirst().orElseThrow().text()` ends the stream that extracts JSON text from a raw-schema structured outputs response in the Claude Java SDK. Structured outputs make Claude's response follow a JSON schema. The stream begins at `content()` and uses `flatMap` to reach the text blocks. Jackson can then read the string as a `JsonNode`.

```java
String json = client.messages().create(createParams).content().stream()
    .flatMap(contentBlock -> contentBlock.text().stream())
    .findFirst()
    .orElseThrow()
    .text();

JsonNode contact = new ObjectMapper().readTree(json);
```

For a nested schema with arrays and descriptions, see `StructuredOutputsRawExample.java` in the `anthropics/anthropic-sdk-java` repository.